# Checklist before running a Claude Tag settings script

Work through these checks before a Python script updates Slack channels through the Claude Tag API.

**1. Access**

- The organization is a Claude Enterprise organization. No other organization can use this API.
- `ANTHROPIC_API_KEY` holds an Enterprise Admin API key.
- The team knows that the API is in beta, under the header `experimental-claude-tag-2026-10-21`.

**2. Channel IDs**

- Every target has a Claude Tag ID with the `slch_` prefix. If you have only Slack's own IDs for the workspace and channel, look the ID up and store it:

```python
import anthropic

client = anthropic.Anthropic()

page = client.beta.organization.claude_tag.slack_channels.list(
    slack_workspace_id="T01ABCD2EFG",
    slack_channel_id="C05HJKL6MNP",
)

ids = [channel.id for channel in page.data]
```

- The script handles an empty `page.data`. The remedy is to set up the channel, which gives it an ID. In a Slack Enterprise Grid, search under the Grid's ID before setting anything up.

**3. Failure handling**

- A rejected request is treated as having changed nothing. If a request carries three settings and the API refuses one, the other two aren't stored either. This holds for channels and for workspaces.

**4. Disruption**

- Any change to the guest policy is flagged. That policy sets what Claude does while a Slack guest is present, and `restrict` keeps Claude from answering while a guest is in the channel. Changing it on a channel can end Claude's running sessions there. Changing it on a workspace can end sessions in each channel that inherits it.